A partner at a two-person firm is tired of prompts. She already lets new versions of her community skills apply automatically, and now she wants the quality review switched off too.

The Legal Builder Hub plugin, from Anthropic's claude-for-legal repository, treats that pairing as a conflict. Its `customize` skill tells Claude to flag the tension whenever a change would make the profile internally inconsistent. It gives two examples. One is hers: auto-update on combined with QA strictness off, where QA strictness governs how aggressively `/skills-qa` flags issues on a candidate skill. The other is a practice profile, the list of practice areas in scope, that doesn't match any installed plugin.

So when she requests the change through `/legal-builder-hub:customize`, the skill calls for Claude to point out that the two settings pull against each other.